**Why does printing streamed text take two TryPick calls?**

*Reading a teammate's Claude streaming loop in C#, I see two chained checks before anything is printed. The second looks redundant to me. Can I drop it?*

Keep both, since they work at different levels. In the Claude API C# SDK, the first call picks the content block delta event out of the `RawMessageStreamEvent`. The second call looks at that event's `Delta` property and picks the text part of it. The string itself is in `text.Text`, which `Console.Write` prints as it arrives:

```csharp
if (streamEvent.TryPickContentBlockDelta(out var delta) &&
    delta.Delta.TryPickText(out var text))
{
    Console.Write(text.Text);
}
```

Use these fragments for display. For the complete content, take the final `Message` that the SDK builds, for example through a `MessageContentAggregator`, instead of joining the pieces yourself.